**Q: Turns out a plugin connects late and lands inline on the second request of each Claude conversation. Nobody planned that. Do we need some workaround design for it?**

No redesign is called for. That edit is accidental, and accidental edits are removed outright.

On Claude models with preserved thinking, including Claude Mythos 5.2 and Sonnet 5.5+, each thinking block's `signature` records the `system` prompt, `tools` and messages that preceded it. A plugin changing those between request 1 and request 2 invalidates the reasoning after the edit. A timestamp nobody needed in the system prompt belongs to the same category and gets the same treatment: delete it.

Edits your product relies on are handled differently. A deliberate one, such as a compaction, is replaced with its append-only form.